`claude_tag_categories[]` and `claude_tag_user_ids[]` filter Claude Tag (Claude in Slack) usage in `GET /v1/organizations/analytics/user_cost_report`, the legacy Claude Enterprise per-user cost report. The first accepts the spend categories `dm`, `engaged`, `monitoring`, `proactive` and `scheduled`, and usage with no category never matches. The second takes Slack user IDs such as `U0123ABCDEF`, not claude.ai user IDs. It never matches usage outside Claude Tag, or Claude Tag usage that is not attributed to a single user.

```http
GET /v1/organizations/analytics/user_cost_report?starting_at=2026-03-01T00:00:00Z&claude_tag_categories[]=dm&claude_tag_user_ids[]=U0123ABCDEF
```